**`session.usage` as a cumulative snapshot**

`session.usage` is the Claude Managed Agents event that reports consumption. Each one is a snapshot of the session's cumulative usage and its tracked list cost, so the figures describe the session so far and not a single step. Because the values are cumulative, adding several snapshots together would count the same consumption more than once. Failures are outside this event's job: an error that occurs during processing is reported by `session.error`.